# Questions from gateway administrators about Claude Desktop v1.40609.0

These answers describe the 2026-08-27 release for third-party (3P) deployments of Claude Desktop that use a gateway.

**Does `toolSearchEnabled` switch on other Claude Code betas?**
No. The release changed the key on gateway deployments so that it enabled tool search and nothing else. Other experimental Claude Code betas remained suppressed.

**Can users open SSH remote sessions in the Code tab through a gateway?**
Yes. The beta `sshHostAllowlist` key turned them on, and a gateway was a supported setup, alongside a Claude API key and Foundry. Bedrock and Vertex qualified when they used token-based credentials. Sessions with a file-based credential kind were refused at start, with a message naming that kind.

**Where do Anthropic's plugin marketplaces come from in Setup?**
The Setup window's Add menu for `allowedPluginMarketplaces` gained prefilled entries for Anthropic's Cowork and Claude Code plugin marketplaces.

**Which settings left beta?**
Three were no longer marked Beta: `allowedPluginMarketplaces`, the built-in GitHub MCP preset and `otlpTracesEnabled`.

**Can the Usage page show cost instead of tokens?**
It could once the organization had turned on cost estimates. The chart then toggled between tokens and estimated cost, plotted per day, or per week at 90 days. Days containing turns without an estimate appeared as gaps rather than as $0.